Automated sync, as offered by Argo CD and similar tools that manage a deployment, conflicts with a Kubernetes rollback of self-hosted Claude Managed Agents. Left on, it can reverse the operator's changes and restart components that were stopped on purpose. It is turned off for the rollback, and two conditions must both be met before it comes back on: everything is running again, and the tool's source matches what was deployed.